**Q: With the human-resources plugin installed, if I just type something like "who should we hire next", that should be enough to bring in the org planning help, correct?**

Yes. "who should we hire next" is one of the trigger phrases written into the description of the org-planning skill, which belongs to the human-resources plugin in anthropics/knowledge-work-plugins. The other listed phrases are "org planning", "headcount plan", "team structure" and "reorg". You are not limited to those exact words, because the description also says that the skill applies when the user is thinking about team size, reporting structure or organizational design. Skills in this plugin are domain knowledge that Claude uses automatically when relevant, so a question about reporting lines fits the skill's stated scope.